Beekeepers chat with a hive-health advisor that was just given a second Claude model for busy hours. The first request after each handoff fails with a 400, and the developer, suspecting that old reasoning is being refused, starts writing code to trim the transcript.

The error text deserves a read first. If it names the `thinking` field, the failure comes from request validation on the Claude API: the target model rejects that `thinking` configuration. It is not a binding failure, the kind tied to a replayed thinking block's `signature`. A block that the new model cannot read is dropped, not rejected.

Leave `messages` exactly as they are, thinking blocks included, and choose a `thinking` setting and message shapes that each model in the route accepts. One shape to check is mid-conversation `role: "system"` messages, which Claude Sonnet 5, for example, does not accept.